# Accounts Payable Accruals in the journal-entry-prep Skill

The Finance & Accounting plugin in Anthropic's GitHub repository anthropics/knowledge-work-plugins contains a skill called journal-entry-prep. Its front matter states its purpose and sets `user-invocable` to `false`:

```yaml
name: journal-entry-prep
description: Prepare journal entries with proper debits, credits, and supporting documentation for month-end close. Use when booking accruals, prepaid amortization, fixed asset depreciation, payroll entries, revenue recognition, or any manual journal entry.
user-invocable: false
```

A warning opens the skill's text: it "assists with journal entry workflows but does not provide financial advice," and qualified financial professionals should review all entries before posting.

The first entry type it treats is the accounts payable accrual, which records goods or services that have been received but not yet invoiced when the period ends. The typical entry debits an expense account and credits accrued liabilities. When the cost is asset-qualifying, it is capitalized rather than expensed.

Because no invoice exists yet, the amount has to be calculated from other records. The skill names four: open purchase orders (POs) whose receipt has been confirmed, contracts under which services were rendered but not billed, recurring vendor arrangements such as utilities, subscriptions and professional services, and employee expense reports that were submitted but have not been processed.

Four practices govern the estimate. The accrual should be reversed in the following period, and the skill recommends auto-reversal for this. The estimation methodology should stay consistent from one period to the next. The basis of each estimate should be documented, whether it is a PO amount, contract terms or a historical run-rate. Finally, actual amounts should be tracked against the accrual so that future estimates can be refined.